**The message history as the memory of a thinking agent**

An agent on the Claude API that uses tools keeps a list called `messages` and sends it with every request. With thinking turned on, Claude's responses can contain thinking blocks, which hold its reasoning, and these blocks belong in the list along with text and tool calls.

Anthropic's inventory agent tutorial shows why, using the Python SDK and `claude-opus-5-6`. A user asks whether product MUG-7 will sell out before a reorder lands. In the illustrated run, Claude reasons that it needs stock and sales figures and looks up MUG-7. When the record arrives, it reasons again, estimates about 3 weeks of stock, and looks up supplier SUP-2. After the second record, it reasons a third time, compares the stock with a 4-week lead time, and answers. Reasoning anew after each tool result is called interleaved thinking.

That exchange needs three API requests, yet all three form a single assistant turn. The turn starts with the user's question and closes with the final answer, however many calls lie between them.

Within the turn, the thinking blocks have to travel back exactly as Claude produced them. A loop that edits them or rebuilds them receives a 400 error. The simplest way to comply is to leave the response intact and store it before the tool results:

```python
# Send the response back whole, thinking blocks included
messages.append({"role": "assistant", "content": response.content})
# ...run the tool calls and build results...
messages.append({"role": "user", "content": results})
```

The order matters as much as the content. The assistant message with Claude's thinking and tool call comes first, and the user message with the results follows it.